**No need to diagnose a throttled plugin call**

Going over a per-minute limit, hitting a short capacity shortage, and uploading past the organization's content-scan rate are different situations with the same remedy. Capacity shortages can affect uploads, validations, and changes to the version that members are served, while the scan rate affects uploads. The Plugins API for Claude Enterprise answers each with status `429`, and the client pauses for the number of seconds given in `retry-after` before sending the request again.